**Q: I'm a developer on our Claude Team plan. Can I switch on Code Review for my repo myself?**

Only if you are an Owner or Primary Owner. On Team and Enterprise plans, those roles enable Code Review for Claude Code once for the whole organization and then select which repositories it covers. The owner role in Claude isn't sufficient alone: the person doing the setup also needs permission to install GitHub Apps in your GitHub organization. If you lack either one, ask someone who has both. Note that organizations with zero data retention enabled can't use Code Review at all.